No role argument is needed when Ruby code instantiates the class for a role itself in Claude API Ruby SDK v2 (API version `2026-10-21`):

```ruby
Anthropic::UserMessageParam.new(content: "Hello, Claude")
```

Going through the union is stricter. Arguments must be keywords, which means splatting a hash with `**hash`, and a missing or unrecognized `role:` ends in `ArgumentError`. Given one of the three valid roles, an instance of the matching class comes back from `Anthropic::MessageParam.new`.